A QA engineer on Linux wants Claude Code to run browser tests with Chromium while its commands stay in the sandbox, the restricted environment that limits what commands can touch. His workaround has been to run the tests himself in another terminal and paste the results back.

Chromium creates user namespaces, a Linux isolation mechanism, and so does rootless podman. Claude Code 2.1.305 (October 20, 2026) added the setting `sandbox.allowNestedUserNamespaces` so that sandboxed commands on Linux can create them. Turning it on in settings gives sandboxed commands that ability.

The setting has a real cost: it lets sandboxed commands get around the sandbox's file protections. The engineer has to weigh in-sandbox browser tests against that loss before he enables it.